**Worked example: giving a Claude Managed Agents session a CSV file, in Go**

A developer has `data.csv` on disk and wants an agent to work with it. In Claude Managed Agents this takes two calls in the Go SDK's beta namespace: an upload, and then a session that mounts the uploaded file. The agent and environment already exist, and their IDs are available as `agent.ID` and `environment.ID`.

The upload accepts an open file in the `File` field and returns an object whose `ID` names the stored copy:

```go
csvFile, err := os.Open("data.csv")
if err != nil {
    panic(err)
}
defer csvFile.Close()

file, err := client.Beta.Files.Upload(ctx, anthropic.BetaFileUploadParams{
    File: csvFile,
})
if err != nil {
    panic(err)
}
```

Next comes the session. Its `Resources` slice lists what to mount, and a file entry uses the `OfFile` variant, pairing `FileID` with a `MountPath`:

```go
session, err := client.Beta.Sessions.New(ctx, anthropic.BetaSessionNewParams{
    Agent: anthropic.BetaSessionNewParamsAgentUnion{
        OfString: anthropic.String(agent.ID),
    },
    EnvironmentID: environment.ID,
    AsyncTools: anthropic.BetaManagedAgentsSessionAsyncToolsParamsUnion{
        OfEnabled: &anthropic.BetaManagedAgentsSessionAsyncToolsEnabledParams{},
    },
    Resources: []anthropic.BetaSessionNewParamsResourceUnion{{
        OfFile: &anthropic.BetaManagedAgentsFileResourceParams{
            FileID:    file.ID,
            MountPath: anthropic.String("/data.csv"),
        },
    }},
})
if err != nil {
    panic(err)
}
```

`FileID` takes `file.ID` directly, while the path is wrapped with `anthropic.String`. This session also switches on async tools. That setting is the `AsyncTools` union, and pointing `OfEnabled` at an empty `anthropic.BetaManagedAgentsSessionAsyncToolsEnabledParams` struct is what enables it. The result is a session bound to the existing agent, running in the chosen environment, with the uploaded data mounted at `/data.csv`.